Code for the Zoom Video SDK on Linux may need four call edits to match version 2.4.12, going by examples in the Zoom plugin's video-sdk/linux skill that should be confirmed against current SDK headers. A user's video status moved from `user->getVideoStatus()` to `user->GetVideoPipe()->getVideoStatus()`. Sending switched from `sender->send()` to the capitalized `sender->Send()`. The speaker, once read with `info->getSpeaker()`, comes back directly as a `const zchar_t*` from `info->getSpeakerName()`. A message's sender, formerly `message->getSenderUser()`, is obtained with `message->getSendUser()`.